A Claude Code session with Chrome connected, such as one started with `claude --chrome`, takes browser tasks as plain-language prompts. This example has Claude search the Claude Code docs site and report the results:

```text
Go to code.claude.com/docs, click on the search box,
type "hooks", and tell me what results appear
```

If Claude Code asks for permission before a browser action, approve it. Claude then opens a new tab and starts the task.